A tutoring site grades geometry proofs with Claude Haiku 5.5. Its developer raised effort to `max` for the hardest problems while `"thinking": {"type": "disabled"}` was still in the request. The resulting 400 error ends with "Use effort 'high' or below, or enable thinking." The developer wants to keep the higher effort but is unsure which value "enable" refers to.

In the Claude API's error messages about turning thinking off, "enable thinking" means adaptive thinking. A request can ask for it in either of two ways. One is to remove the `thinking` field altogether. The other is to state the type:

```json
{
  "thinking": {"type": "adaptive"},
  "output_config": {"effort": "max"}
}
```

The same reading applies when the phrase appears in an error for Claude Opus 5, or for Claude Sonnet 5.5 running with `"between_tools"`.